A maker of climbing hardware is revered among climbers and unknown to most other people. Its chief executive asks counsel whether that reputation is enough to stop an unrelated business from weakening the name. The `infringement-triage` skill in the ip-legal plugin of Anthropic's claude-for-legal repository treats this as a trademark dilution question. It tells Claude to apply the federal TDRA (15 U.S.C. § 1125(c)) and any applicable state statute.

The obstacle is the fame threshold. According to the skill, the senior mark must be famous to the general consuming public, and "a niche-famous mark is not enough." It cites *Starbucks Corp. v. Wolfe's Borough Coffee, Inc.*, 588 F.3d 97 (2d Cir. 2009) as representative.

If the senior mark is not plainly famous nationally, the skill says to flag dilution as a stretch. The flag goes to an attorney, who decides.